**Q: My agent started a watch with the `Monitor` tool and I don't need it anymore. How does it get stopped before the timeout? I'm using the TypeScript Agent SDK.**

The `Monitor` tool returns a `MonitorOutput`, and its `taskId` is the background task ID of the running monitor. Using that ID with the `TaskStop` tool cancels the watch early.

The same result includes `timeoutMs`. It may also include `endsWithFinalResponse`, which is `true` when the monitor stops at the calling subagent's final response. The full type is:

```typescript
type MonitorOutput = {
  taskId: string;
  timeoutMs: number;
  persistent?: boolean;
  keptInSandboxByCheck?: boolean;
  endsWithFinalResponse?: true;
};
```